At a fintech company, Olu wants the payments team on tighter Claude Code rules than the design-systems team. He has been hunting for a way to write per-team branches inside a single policy file.

A Claude Code `managed-settings.json` file or MDM profile gives everyone it reaches one policy. To treat a group differently with those mechanisms, Olu deploys a different file or profile to that group's machines: one for payments, another for design systems.

Two other routes handle groups as well. On an Enterprise plan, server-managed settings can give each group its own configuration. A self-hosted Claude apps gateway delivers managed settings per IdP group, meaning the groups in the company's identity provider.

If Olu has neither an Enterprise plan nor a gateway, separate files or profiles are his option.